Two writing problems can explain why Claude Code doesn't follow an instruction. One is vagueness: a phrase like "format code nicely" is weaker than a concrete rule like "Use 2-space indentation". The other is contradiction, because Claude may arbitrarily pick either side when two files disagree about the same behavior. Both are worth checking in your CLAUDE.md files, the markdown files that hold your persistent instructions.